**Q: I run a little café and just tried the review-reputation skill from Anthropic's Small Business plugin. It asked me to download my reviews. Why bother, when they're all online anyway?**

The skill tells Claude to ask for a review export the first time it runs, because an export is its preferred way to read public reviews. According to the skill, Google Business Profile and Yelp both let the owner download their reviews. The exported file carries the rating, the date, the reviewer name and the full text of each review. It also includes reviews that the public page paginates away, which a web fetch can miss. The skill says the download takes the owner two minutes and improves every run afterward.